**My coworker says that on Windows I have to browse to a mapped network drive in the folder picker before Claude Desktop can use it in a task. Still true?**

That was the old behavior. Claude Desktop v19.39161.4 (December 18, 2026) changed it for tasks that run on your computer on Windows. From that version, when you ask Claude to use a folder on a mapped network drive, it asks you to allow that folder, so you no longer have to choose it in a picker yourself.

The question comes once per task. Expect to approve the folder a single time within a task and to be asked again when another task needs it. Your coworker's description matches versions before v19.39161.4.